**Q: Entra ID sign-in in Claude Desktop on 3P with Microsoft Foundry gets as far as the token step and then fails. What should I check first?**

Look at the permissions on the app registration. Open it under **App registrations** in the Microsoft Entra admin center and confirm that the **Azure Cognitive Services** permission is both granted and consented. If you use the device-code flow, which is the default for `inferenceFoundryAuthFlow` and shows a code to enter at microsoft.com/devicelogin, also confirm that **Allow public client flows** is enabled. That second check is specific to device code here, because the browser flow works with **Allow public client flows** disabled.